**We use an API key with Claude Platform on AWS, not SigV4. Surely AWS STS permissions are irrelevant for us?**

They apply to you too. Any principal that calls Claude Platform on AWS, by SigV4 or by API key, must be allowed two AWS STS actions: `sts:GetWebIdentityToken` and `sts:TagGetWebIdentityToken`.

The reason is how the gateway works. It calls STS as your principal to obtain a JWT, then forwards that token to Anthropic. Your principal's permissions therefore have to cover the STS call.

Lacking either action, requests fail with a 403 `permission_error`, even if all the necessary `aws-external-anthropic` actions are granted. The error message names the denied action, so read it to see which of the two you need to add.